**The PDF Viewer plugin for Claude: an overview**

PDF Viewer is a plugin listed on the Claude marketplace at claude.com/marketplace/plugins/pdf-viewer. It lets a person view, annotate, and sign PDFs in a live interactive viewer.

The listing names four kinds of work that the plugin supports. A user can mark up contracts, fill forms with visual feedback, stamp approvals, and place signatures. Once that work is done, the user can download the annotated copy of the PDF.

Three sorts of items come with the plugin. The first is a component named "PDF", which the listing labels "Runs on your computer". The second is a skill named view-pdf. The third is a set of four slash commands, each written with a leading slash: /annotate, /fill-form, /open and /sign.

The view-pdf skill is described as an "Interactive PDF viewer." Its description also states when it should be used: when the user wants to open, show, or view a PDF and collaborate on it visually. The visual collaboration it names includes annotating, highlighting, stamping, filling form fields, placing a signature or initials, and reviewing markup. Several of those activities match the plugin's stated uses, including the stamping of approvals, the filling of forms and the placing of signatures.